The `content` field of a `tool_result` block in the Claude API's beta Messages endpoint (POST `/v1/messages`) holds what a tool call returned. It is optional and takes one of two forms. The first is a plain string. The second is an array whose items can be text blocks, image blocks, search result blocks, document blocks, `tool_reference` blocks or `browser_state` blocks.

```json
{
  "type": "tool_result",
  "tool_use_id": "call_01",
  "content": [{"type": "text", "text": "3 rows found"}]
}
```